**Q: Two of my marketplaces both have a plugin called formatter. How does the Claude Code CLI know which one I mean?**

You tell it by qualifying the name. Wherever a `claude plugin` subcommand takes a `<plugin>` argument, Claude Code accepts either the bare plugin `name` or the qualified form `name@marketplace`. When the same name exists in two marketplaces, use the qualified form:

```bash
claude plugin install formatter@my-marketplace
```

Here `formatter` is the plugin and `my-marketplace` is the marketplace that it comes from.

Two subcommands are stricter. `configure` and `restore-set-aside` take only `name@marketplace`, so you must include the marketplace with them even when the name is unique among your marketplaces.